Hannah, an Owner at a publishing house, set up a Claude Tag channel rule so that Slack channels named `book-*` would share one bundle of access. The next day an editor created a public `book-spring-list` channel, and Claude joined without an invite. An older `book-archive` channel still had no Claude in it.

Both results follow from how rules work. Whichever way a channel rule is added, its pattern is also an auto-join pattern, so Claude starts joining matching public channels when they're created or renamed. The rule itself doesn't add Claude anywhere; only the auto-join patterns or an invite do. To bring Claude into `book-archive`, someone can invite it in Slack.

After adding or changing a rule, Hannah should test it with a new thread in a matching channel, since access changes take full effect in new threads.